`uploads/`, `outputs/`, and `audit.jsonl` are found in the working directory of a session under `local-agent-mode-sessions/`, in the application-data directory of Claude Desktop on third-party (3P). The `uploads/` subdirectory has copies of files attached to the conversation and of long pasted texts. The `outputs/` subdirectory receives the files that Claude creates. `audit.jsonl` is the session audit log of one task or Chat conversation.